**`fork_session=True` in the Python Agent SDK**

`fork_session=True` is a `ClaudeAgentOptions` field in the Python Claude Agent SDK. Set together with `resume`, it makes `query()` start a new session from a copy of the resumed session's history. The fork's ID arrives as `session_id` on the `ResultMessage`.

```python
import asyncio
from claude_agent_sdk import query, ClaudeAgentOptions, ResultMessage

session_id = "..."  # ID of the session to fork


async def main():
    forked_id = None
    try:
        async for message in query(
            prompt="Instead of JWT, outline how OAuth2 would work for the auth module",
            options=ClaudeAgentOptions(
                resume=session_id,
                fork_session=True,
                max_turns=5,
            ),
        ):
            if isinstance(message, ResultMessage):
                forked_id = message.session_id
    except Exception as error:
        print(f"Session ended with an error: {error}")

    print(f"Forked session: {forked_id}")


asyncio.run(main())
```

The `try` block is there because a single-shot `query()` raises after yielding an error result.